# Events in the MCP Inspector CLI

The MCP Inspector CLI (`mcp-inspector --cli`) connects to a server, sends the single request named by `--method`, prints the result and exits. Two of its methods belong to the Events extension, identified as `io.modelcontextprotocol/events`. That extension exists only on the 2026-07-28 protocol and later, so the connection must be a modern one. You get that by passing `--protocol-era modern` or by using a catalog entry that has `protocolEra: "modern"`. On a legacy connection, or against a server that doesn't advertise the extension, neither method sends anything, and each exits `1` with the code `events_unsupported`.

The first method, `events/list`, shows what a server offers. It gathers every event type across all pages:

```bash
mcp-inspector --cli https://example.com/mcp --protocol-era modern --method events/list
```

A type whose `x-mcp-header` annotations are invalid is left out of the list and reported under `excluded`.

The second method, `events/poll`, fetches events of one type:

```bash
mcp-inspector --cli https://example.com/mcp --protocol-era modern \
  --method events/poll --event-name deploy.completed \
  --event-arg region=us-west1 --cursor "$CURSOR"
```

Its output has four parts: the events, the `cursor` to pass back on the next poll, `hasMore`, which means poll again now, and `nextPollMs`, which says when to poll next.

Push delivery, `events/stream`, works differently. It is a long-lived subscription, which doesn't fit a client that exits after one request, so it isn't one of the CLI's one-shot methods. The mcpdo connection client, which keeps a connection open between commands, handles it through `mcpdo events/stream`.